**A handover conversation: what goes in a file and what goes in a Secret**

Dana, an engineer, has just received a tunnel ID, a domain, and tokens from her organization's Owner for a Claude Enterprise MCP tunnel. She asks a colleague, Ravi, where each belongs in the Helm install.

*Dana:* Do the tokens go in `values.yaml`?

*Ravi:* No. That file has the ID, the domain, the routes, and only the names of Secrets: `connectTokenSecret: tunnel-connect` under `tunnel`, and `setupTokenSecret: tunnel-setup` under `certificates`.

*Dana:* How does the connect token reach the cluster, then?

*Ravi:* You make a dedicated namespace and paste the token at a prompt. It lands in the Secret `tunnel-connect`, under the key `connect-token`.

```bash
kubectl create namespace mcp-tunnel
(
  printf 'Connect token: '; read -rs TOKEN; echo
  [ -n "$TOKEN" ] && printf %s "$TOKEN" |
    kubectl -n mcp-tunnel create secret generic tunnel-connect \
      --from-file=connect-token=/dev/stdin
)
```

*Ravi:* You'll see `secret/tunnel-connect created` when it works.

*Dana:* Our forward proxy asks for a username and password. Can I embed them in its URL?

*Ravi:* Leave them out. The address is stored in the pod spec and in the Helm history. The better path is a rule on the forward proxy that admits the stack without credentials. Then the plain address goes under both `setup.extraEnv` and `tunnel.client.extraEnv`:

```yaml
- {name: HTTPS_PROXY, value: "http://proxy.example.corp:3128"}
```

*Dana:* I retyped the domain from a message. Will setup complain if I slipped?

*Ravi:* It can't detect a wrong domain. Ask the Owner to compare the ID and domain in your `values.yaml` with the tunnel's page in claude.ai.